`POST /services` creates a PagerDuty service from a `service` object, shown below in shorthand where keys without values are filled in by the caller. The pagerduty-api skill in Anthropic's claude-tag-plugins repository also documents `GET /services`, which lists services with the parameters `query`, `team_ids[]`, `include[]` and `sort_by`, and `/services/{id}`, which supports GET, PUT and DELETE for one service.

```
{"service":{"type":"service","name","description","escalation_policy":{...},"alert_creation":"create_alerts_and_incidents","incident_urgency_rule":{...},"auto_resolve_timeout","acknowledgement_timeout"}}
```